**Just inherited a Managed Agents agent from someone who left. What's the fastest way to see whether its setup follows Anthropic's security advice?**

Let Claude Code check it. The Claude API skill that ships with Claude Code includes a command that compares a Claude Managed Agents (beta) agent, its environments, and its vaults with Anthropic's secure deployment guide.

Two steps come first: update Claude Code, and set up the `ant` CLI for the workspace that the agent belongs to. Then run:

```text
/claude-api managed-agents-secure
```

Running it on an unfamiliar agent alters nothing, because the command makes no changes. You get a report listing each setting to change with its recommended value, plus the questions that only you can answer. Applying the fixes is left to you.